`workflow_run.phase_started` marks the beginning of a phase in a Claude Managed Agents (beta) dynamic workflow run. It carries `workflow_run_id` and `workflow_run_phase_id`, and it has no name for the phase. Today `workflow_run_phase_id` always equals the `id` of an entry in `phases`, the list of declared phases sent on `workflow_run.created`. Find the name in that list, and use the id itself if no entry matches.